**`Plugins.Delete` in the Anthropic Go SDK (beta)**

`client.Beta.Organization.Plugins.Delete` removes an organization plugin. The method belongs to the beta surface of the Anthropic Go SDK (anthropic-sdk-go) and has three arguments: a context, the plugin ID as a string, and a value of type `anthropic.BetaOrganizationPluginDeleteParams`. It sends DELETE /v1/organizations/plugins/{plugin_id}. The return value is `*anthropic.BetaDeletedPlugin` plus an error, which differs from the `*anthropic.BetaPlugin` that `New`, `Get` and `Update` return.

```go
// body: anthropic.BetaOrganizationPluginDeleteParams
deleted, err := client.Beta.Organization.Plugins.Delete(ctx, pluginID, body)
```